**The `MODEL` constant in the support agent example**

`MODEL` holds the ID of the Claude model used by the Python chatbot in Anthropic's customer support agent guide. It is assigned in `config.py`:

```python
MODEL = "claude-opus-5-6"
```

`chatbot.py` brings it in along with three other names from the same config file:

```python
from config import IDENTITY, TOOLS, MODEL, get_quote
```

`IDENTITY` is passed as the `system` argument of each Claude API request, `TOOLS` is the list of tool definitions, and `get_quote` is the function that returns a monthly premium. `MODEL` becomes the `model` argument of `messages.create`.